After a weekend server restart, a library-cataloguing agent seems to have forgotten the shelving notes it wrote on Friday. Its Python worker, serving a self-hosted Claude Managed Agents environment, had been terminated abruptly.

`EnvironmentWorker` in the Python SDK should be stopped by cancelling its task, not by killing the process. On cancellation it stops its in-flight work item and uploads changed memory files before exiting. The fix connects `SIGINT` and `SIGTERM` to `task.cancel`, inside the async function where `worker` was built:

```python
import asyncio
import contextlib
import signal

task = asyncio.create_task(worker.run())
loop = asyncio.get_running_loop()
for signum in (signal.SIGINT, signal.SIGTERM):
    loop.add_signal_handler(signum, task.cancel)
with contextlib.suppress(asyncio.CancelledError):
    await task
```

Awaiting the task lets the cleanup finish, and `contextlib.suppress(asyncio.CancelledError)` keeps the expected cancellation from surfacing as an error.